**Which launch calls need an attorney confirmation**

Two of the four calls in a launch review are clearances: "Clear to ship" and "Ship with conditions". For a user whose configured role is Non-lawyer, neither may be issued until that user explicitly answers yes to having reviewed the launch with an attorney. The other two, "Blocked pending X" and "Needs escalation", count as review calls and can be issued with no such confirmation. Claude receives this instruction from launch-review, a skill in the product-legal plugin of Anthropic's claude-for-legal GitHub repository, with the role read from `## Who's using this` in the plugin config.